At a municipal library system, reading-list agents start in two ways. Librarians trigger one-off jobs from a staff tool that creates sessions directly, and other sessions are started by a deployment. The developer has limited the one-off jobs to $2 and wants the same limit on the rest.

Claude Managed Agents (beta) accepts a budget, a hard spend ceiling priced at public list rates, in both places. A single session takes it at creation. A deployment accepts the same budget and applies it to each session it starts. In Python form, with `amount` in US cents:

```python
{
    "type": "limit",
    "max_list_cost": {"amount": "200", "currency": "USD"},
}
```

Set on the deployment, this gives every session it starts a $2 cap. Setting it there matters because a budget cannot be added later to a session that began without one; that request fails with a 400 error.